**The three causes of `linked_billing_required`, in order**

`403 linked_billing_required` affects organizations that Anthropic has limited to billing customers in Claude Platform OAuth linked billing (beta). A user profile is your record to which a customer's Claude organization links. Check these in sequence:

1. The Claude API request bills no customer: `billing_policy` lacks `bill_to: "user_profile"`, and no customer's access token is used.
2. The user profile is linked to the organization that owns your app, and the app's status isn't **Testing**.
3. The profile's `access_type` isn't `passthrough`.